**Three summaries, one thinking block: which ones matter?**

A `claude-haiku-5-5` conversation on the Claude API is summarized at turn 10. Claude produces a thinking block at turn 15, and that turn is retained through further summaries at turns 18 and 25. Only the last two affect the block, and each must have run on a model with preserved thinking. The summary at turn 10 predates the block and is not held against it. Routing all summarizing calls to `claude-haiku-5-5` satisfies the rule, which is the model condition for compaction requests in the `compact-2026-09-04` beta.